**The `directory` backend on Docker Compose**

The `directory` backend in `compose.config.yaml` turns on the Files API (preview) for a self-hosted Claude Managed Agents stack on Docker Compose, keeping files in the stack's `files` volume. Confirm that the host has 1 GiB of memory to spare, then add the setting, which takes effect after the server and sandbox service restart:

```yaml
files:
  store: {backend: directory, directory: {path: /srv/files}}
```

Be careful with `docker compose down -v`, which deletes the `files` volume along with every file inside.